**A colleague told me the PicPay plugin for Claude has just one Open Finance tool, for listing connected accounts. Is that all there is?**

No, there are four. The PicPay plugin on the Claude marketplace does list a connected-accounts tool, but three more share the `open_finance_` prefix:

- `open_finance_connected_accounts_list`
- `open_finance_prepaid_transactions_list`
- `open_finance_credit_card_transactions_list`
- `open_finance_prepaid_balance_get`

By their names, the four refer to connected accounts, prepaid transactions, credit card transactions and a prepaid balance. Two of them include "prepaid" in the identifier. Together they account for four of the 17 tools named on PicPay's listing.